**Requests that the message log doesn't show**

Devon operates a research assistant built on the TypeScript Agent SDK and logs every message that `query()` yields. He assumed this log accounted for all API activity, including whatever produces the context-usage figures his users check.

That assumption has an exception. Claude Code computes the `/context` report with token-counting API requests, and those requests don't appear in the Agent SDK message stream. What Devon's loop does receive is the finished report: an `SDKAssistantMessage` delivering the `/context` result, with the structured `SDKContextUsage` object in its `context_usage` field.

He should therefore read his message log as showing the outcome of a `/context` report and not the token-counting calls behind it. Agent SDK v0.3.232 and later export the `SDKContextUsage` type for handling that outcome in code.